**What to have ready before a target search**

A partner who leads healthcare investing asks his team for "some new names" and gets back a scattered list of companies of every size. He wonders what a search needs to be told up front.

The `deal-sourcing` skill in the private-equity plugin of Anthropic's anthropics/financial-services repository sets this out in its discovery step. It tells Claude to ask the user which sector or industry they are looking in, with examples such as "B2B SaaS in healthcare" and "industrial services in the Southeast". Claude then works from five deal parameters:

- revenue range
- EBITDA range (earnings before interest, taxes, depreciation and amortization)
- growth profile
- geography
- ownership type: founder-owned, PE-backed, or corporate carve-out

The skill's own sample request combines several of them: "Find me founder-owned industrial services companies in Texas doing $10-50M revenue". It names ownership, sector, geography and revenue in one line.